**Q: The Tray.ai plugin for Claude only handles sales work, right? My team mostly deals with orders and renewals.**

No, sales is only one of the areas it covers. The Tray.ai plugin in the Claude marketplace lets users build and automate workflows across marketing leads, sales opportunities, orders, renewals and reporting. Orders and renewals both appear by name, so your team's work falls within the stated scope. The listing also ends that list with "and more", which means the five named areas are examples and the list is open-ended. Tray.ai works by connecting Claude to your applications, and the workflows that you build can span any of those business areas.